**Can a started session switch to another model?**

No. In Claude Managed Agents, currently in beta, a session that has been created cannot be moved to a different model, and its `system` and `skills` values are equally locked. The only agent fields open to change afterward are `tools` and `mcp_servers`. A developer who wants to try the same agent with another `model`, another `system` value or other `skills` makes that choice while creating a session. The mechanism for doing so is agent configuration overrides.